**I assumed `summary.json` is where I write the average scores for each round. What key do they go under?**

None, since that file isn't for aggregate statistics. In the hill-climbing layout for Claude app evals, the report recomputes aggregates from `results.jsonl`. `summary.json` is a header describing one variant, meaning the baseline or one round's version such as `v1`.

```json
{ "description": "Enable web_search tool",
  "target": "system_prompt",
  "suspicious": "val lift not replicated on a second seed" }
```

Every field is optional. If you set `target`, pick one of four values: `"system_prompt"`, `"skill"`, `"tools"` or `"code"`. `description` and `suspicious` hold text, as in the example.